Priya has just joined a small software team that is adding calling features to an internal tool, and her first job is to work out which settings the project needs before anyone writes code. She wants one list to start from.

The partner-built Zoom plugin for Claude, published in the anthropics/knowledge-work-plugins GitHub repository, has such a list. Its Zoom Phone skill includes a reference of standard `.env` keys, at `partner-built/zoom-plugin/skills/phone/references/environment-variables.md`. A `.env` file holds the environment variables that an application reads for its configuration.

The keys cover three areas: OAuth credentials, webhook signature verification, and settings for Smart Embed, which runs in an iframe. For each variable, the reference says whether it is required, what it is used for, and where its value is found, which is mostly in Zoom Marketplace. Priya can go row by row and note which keys her project needs.